**`session.status_idle` and `stop_reason`**

`session.status_idle` is the Claude Managed Agents (beta) event that signals a session has gone idle, and its `stop_reason.type` says why. A value other than `end_turn` can mean the session is waiting on a tool confirmation or has run out of retries. A loop over the session event stream should therefore exit on every `session.status_idle` and inspect the reason, as this Python SDK code does:

```python
for ev in stream:
    if ev.type == "session.status_idle":
        if ev.stop_reason.type != "end_turn":
            print(f"idle without end_turn: {ev.stop_reason.type}")
        break
```